**Our legal team wants to know what paperwork governs EFS on Claude Platform before we touch it. It's a finished, released product, right?**

Enterprise Frontier Safeguards (EFS) on Claude Platform is still in beta, so tell your legal team to treat it as a beta feature. You use it under your agreement with Anthropic. Examples of the terms that make up that agreement are the Internal use only terms, the Commercial Terms of Service (https://www.anthropic.com/legal/commercial-terms), and the Service Specific Terms (https://www.anthropic.com/legal/service-specific-terms). Those three are a good starting list for the review, along with whatever else your company's own agreement with Anthropic contains.